**Research log: shortlisting remote MCP servers for a Claude API prototype**

**09:10.** Task for today is a shortlist of remote MCP servers, meaning servers that offer services and tools remotely through the MCP protocol. The ones we pick get connected to Claude with the Anthropic MCP connector API. Several companies have deployed servers that developers can reach this way.

**09:30.** Started with the example servers in Anthropic's documentation. Noted the caveat attached to them: they are third-party services designed to work with the Claude API, and Anthropic does not own, operate or endorse them. I've labelled the spreadsheet column "listed as example" so that nobody reads it as "approved".

**10:15.** The examples don't cover everything our prototype needs. They aren't the whole field, though. Hundreds more MCP servers can be found on GitHub at https://github.com/modelcontextprotocol/servers, so I'm continuing there.

**11:40.** Five candidates so far, two from the examples and three from GitHub.

**13:00.** Lena asked whether the two listed ones can skip review. They can't. Vetting is our responsibility as the users, wherever we found the server. Anthropic's guidance is to review each server's security practices and terms before connecting, and to connect only to remote MCP servers we trust.

**14:20.** Added three columns for every candidate: "security practices reviewed", "terms reviewed" and "trusted?". All fifteen cells are empty right now.

**16:45.** Finished the review for two candidates. One is marked trusted. For the other I still have open questions about its terms, so it stays unconnected until they're answered. The remaining three are tomorrow's work.